**Q: First event in my Claude API stream has a message with nothing in its content. Bug?**

No. The `message_start` event in a Claude API stream contains a Message object with empty content, according to the evaluation in the Claude Cookbook's Retrieval Augmented Generation (RAG) guide, published July 2, 2024.

That event comes first, so your code shouldn't look there for Claude's reply. The same evaluation lays out the rest of the sequence: content blocks follow, each with start, delta, and stop events, then `message_delta` events, and finally a `message_stop` event. Ping events may be dispersed throughout the stream. Text updates arrive in the text deltas of the content blocks, after the empty Message object in `message_start`.